The `.claude-science` folder, or another data location the user chose, is where the standalone Claude Science app saved projects, chats, and files. It sits on the computer or server where the app was used, not in the Claude account. The app's closing therefore doesn't delete this work, but the work doesn't move to Claude automatically, and it can't be opened in the app once access ends. Don't delete the folder or erase that computer, since it may hold the only copy.